**Q: Something odd happened. One of our clients shows up twice in a top-customers ranking built from QuickBooks, with the same amount both times. Why would that be?**

The report-builder skill in Anthropic's small-business plugin documents this behavior. According to the skill, the QuickBooks sales-by-customer summary returns two rows for any customer that has sub-customers or jobs underneath it. One is a summary row for the parent, and the other is a separate total row labeled "Total for" that name. Both carry the same figure, and the report's own top-customer list contains both. Read naively, the data ranks the customer twice and overstates every concentration figure computed from it. The skill's remedy is to drop the total rows and keep the parent summary row.